**OpenAlex is a proprietary dataset run by a for-profit company, correct?**

No, that is wrong on both counts. The data in OpenAlex is licensed CC0, and the organization that maintains it is OurResearch, a nonprofit. OpenAlex's listing in the Claude marketplace states both points and calls the service a free, open index of the world's scholarly research, with more than 250 million works and 100 million+ author profiles. The CC0 license describes the data itself. Using the OpenAlex connector for Claude is a separate matter: it runs on the API budget of your own OpenAlex account, where $1 of usage per day is free.